A developer browsing the anthropics/oncall-kit repository on GitHub comes across a chat log about a stalled queue and worries that someone committed a real outage record. The file is `test-fixtures/corpus/threads/INC-2012.md`, and its heading answers the question: "INC-2012 — 2026-05-05 (FICTIONAL — test fixture)". The On-Call Kit, a reference implementation for putting Claude in a team's incident channel, includes made-up incident threads like this one under `test-fixtures/corpus/threads/`.

The fictional thread is laid out as a chat log. An alerts-bot posts that `mq-depth` is firing at 22:45. The responder, Priya Shah, then lists her investigation steps: the `mq.depth` panel, `grep 'lease\|lock' coordinator.log`, and a check for deploys touching the coordinator. She gives the root cause as "lock contention in coordinator after burst" and the fix as "restarted coordinator; drained." She resolves the incident at +44m, with metrics back to baseline.